The `issuer` field of an `agent_identity.wag.authorization_servers` entry in self-hosted Claude Managed Agents holds the exact issuer URL that appears in the OAuth authorization server's metadata. It is required, as is its companion field `urls`, which gives the URL prefixes of the MCP servers that this authorization server protects. A prefix matches whole path segments, and only on the same scheme, host and port. When a prefix has no path, it covers every path.